One sandbox per session is the setup that lets self-hosted Claude Managed Agents sessions (beta) share a memory store while running side by side. Every sandbox comes with its own filesystem automatically, so each session mounts the store without competing for the path. On a single shared filesystem this isn't possible, since both sessions would need the identical mount path at the same moment. A single host can run many of these sandboxes.